**Q: I assumed Claude Desktop had a single telemetry on/off switch for admins. Is that right, and how do I point it at our collector?**

There is more than one switch. The baseline managed configuration, listed under Claude Desktop v1.3036.0 (2026-04-16), included three separate booleans: `disableEssentialTelemetry` blocks essential telemetry, `disableNonessentialTelemetry` blocks nonessential telemetry, and `disableNonessentialServices` blocks nonessential services.

OpenTelemetry export had its own three keys in that baseline. `otlpEndpoint` is a string with the collector endpoint, `otlpProtocol` is an enum for the exporter protocol, and `otlpHeaders` is an object with the exporter headers. All six names are MDM keys, the form used for plist or registry deployment.